NVIDIA contributed a statement to Anthropic's announcement that Claude was generally available in Microsoft Foundry. The company said it uses autonomous AI agents every day. It also said: "With Claude now available in Microsoft Foundry running on NVIDIA GB300 GPUs, more organizations can run advanced, specialized AI agents with the performance, scale and security needed for production."